**Which entries sit under `sources.reply_mode` on the Claude Tag Slack workspace resource in the Anthropic Terraform provider, and can I set any of them?**

The `anthropic_beta_claude_tag_slack_workspace` resource, which represents a Slack workspace your organization has connected, defines six nested schemas under `sources.reply_mode`: `default`, `slack_channel`, `slack_default`, `slack_grid_channel`, `slack_parent_channel` and `slack_workspace`.

Two of the six, `default` and `slack_default`, list no attributes at all. The other four do carry attributes, and every one of them is read-only, so you can read those values but cannot set them in your configuration. The provider is in public beta, and breaking changes may require updates to your configuration.